**Q: Why are retail employees so wary of AI? Is it just resistance to change?**

A: Anthropic's Enterprise AI Transformation Guide for Retail treats the wariness as legitimate skepticism with a history behind it. Retail professionals, it says, have seen many technology initiatives that promised to make their lives easier but added burden and lost customer trust. It names five kinds of disappointment:

- e-commerce platform migrations that disrupted sales during peak season
- "omnichannel" systems that created more integration problems than solutions
- personalization engines that recommended irrelevant products
- inventory systems that showed phantom availability
- marketing automation that generated off-brand content

The guide advises acknowledging these past disappointments rather than ignoring them.